Suppose a hackathon organizer's judging tool has to provision everything from a single Rust binary, with no separate command-line step. The recommended way to define Claude Managed Agents (beta) agents and environments is version-controlled files synced with `ant apply`, and creating them in code is the fallback for cases like this one. Agents are persistent, so the `create` calls run once during setup and the returned IDs are saved.

```rust
use anthropic::types::beta::agents::AgentCreateParams;
use anthropic::types::beta::environments::{
    BetaCloudConfigParams, BetaLimitedNetworkParams, EnvironmentCreateParams,
};

let params = EnvironmentCreateParams::new("judging-env")
    .config(BetaCloudConfigParams::new().networking(BetaLimitedNetworkParams::new()));
let environment_id = client.beta().environments().create(params).await?.id;

let params = AgentCreateParams::builder()
    .name("Submission Checker")
    .model("claude-opus-5-6")
    .build();
let agent_id = client.beta().agents().create(params).await?.id;
```

Each response carries its identifier in `.id`. The tool stores `environment_id` and `agent_id` and reads them back whenever it starts a session for a new submission.